# Code review: reading a marketplace in a child organization

**Context.** A Claude Enterprise parent organization has several linked child organizations. The script calls the Get Plugin Marketplace endpoint of the Claude API's Plugins API with an Admin API key that has the `read:org_audit` scope and was created for all of the parent's linked organizations.

**Submitted code**

```bash
curl "https://api.anthropic.com/v1/organizations/plugin_marketplaces/$MARKETPLACE_ID?organization_id=$CHILD_ORG" \
    -H 'anthropic-version: 2026-10-21' \
    -H "Authorization: Bearer $ANTHROPIC_API_KEY"
```

**Comment 1: request shape.** The URL, the `anthropic-version: 2026-10-21` header and the bearer `Authorization` header match the standard curl call for this endpoint. The only addition is the query string.

**Comment 2: use of `organization_id`.** This is the intended use. A `read:org_audit` or `read:compliance_org_data` key created for all of a parent's linked organizations can name a child of that parent, and the call then reads the child rather than the organization where the key was created.

**Comment 3: validate `CHILD_ORG`.** The variable must hold the child's UUID or its `org_`-prefixed ID. Anything else returns a 400.

**Comment 4: handle the 404.** An organization that is not a child of the key's parent returns a 404, and so does one where the Plugins API is unavailable. The API is unavailable to Claude Platform (Claude Console) organizations and to organizations with HIPAA readiness enabled.

**Comment 5: pace any loop.** The limit is 300 requests per minute for the organization the key was created in, falling to the parent organization if the key has no organization of its own. That budget is shared with every other Plugins API `GET` and validation request, so a loop over children should stay below it.